# A map of the resources inside a BigQuery dataset

The endpoint reference in the bigquery-api skill (bigquery plugin, `anthropics/claude-tag-plugins`) lists these resources beneath `/projects/{p}/datasets/{d}`, where `{p}` is the project and `{d}` the dataset.

| Path | Methods | What it covers |
|---|---|---|
| `/tables` | `GET`, `POST` | List tables, create a table |
| `/tables/{t}` | `GET`, `PATCH`, `PUT`, `DELETE` | Full metadata, partial update, full replace, delete |
| `/tables/{t}/rowAccessPolicies` | `GET` | Row-level security policies |
| `/routines` | `GET`, `POST` | UDFs and stored procedures |
| `/routines/{r}` | `GET`, `PUT`, `DELETE` | One routine |
| `/models` | `GET` | BQML models |
| `/models/{m}` | `GET`, `PATCH`, `DELETE` | One model |

The update verbs differ by resource. A table accepts both `PATCH` and `PUT`, a single routine is listed with `PUT`, and a single model is listed with `PATCH`.

The two table reads return different amounts of detail. Listing `/tables` gives lightweight summaries and takes `maxResults` and `pageToken`. Getting `/tables/{t}` gives the full record: `schema`, the size figures `numRows` and `numBytes`, the layout settings `timePartitioning`, `rangePartitioning` and `clustering`, plus `type`, `view.query`, `materializedView.query` and `externalDataConfiguration`. Pass `selectedFields` for a shorter response.

Views have no separate path in this list, because `POST /tables` creates them as well. An ordinary table is created with a body such as:

```json
{"tableReference":{...},"schema":{"fields":[...]},"timePartitioning":{"type":"DAY","field":"ts"},"clustering":{"fields":["a","b"]}}
```

A view definition takes the place of `schema`:

```json
"view":{"query":"...","useLegacySql":false}
```